Tool definitions come first, system instructions come second, and conversation turns come last when the Claude API decides what a cached prompt contains. Every later layer rests on the earlier layers: the system prompt builds on the tools, and the conversation builds on both. This sequence of `tools`, `system`, `messages` is the cache prefix order used by prompt caching, and it determines which content sits ahead of any block marked with `cache_control`.